**Code review: summarizing Claude Tag rule events in Python**

A colleague submitted this helper for Activity Feed events of type `ccr_agent_proxy_rule_created` and `ccr_agent_proxy_rule_updated`. These events describe a Claude Tag domain entry. The Claude Tag API is in beta for Claude Enterprise organizations. Here `fields` is a dictionary of the event's fields, already extracted, and the organization is confirmed not to use a customer-managed encryption key.

```python
def summarize(fields):
    kind = "blocked" if fields["action"] == "block" else "allowed"
    ports = fields["ports"] or "no ports"
    return f"{kind}: {fields['hosts']} on {ports}"
```

**The `action` test never matches.** A block entry is recorded with the value `deny`. There is also a third value, `require_approval`, for entries that need approval, which this code labels as allowed. Only `allow` marks an allow entry.

**Empty ports are misread.** When an entry matches all ports, `ports` is empty. The `methods` field, which the summary omits, follows the same convention for methods.

**Cut lists pass as complete.** The entry's hosts are in `hosts`, but a long list can be shortened, and `hosts_truncated` is then `true`. `ports_truncated` signals the same for ports.

Revised version:

```python
LABELS = {
    "allow": "allow entry",
    "deny": "block entry",
    "require_approval": "approval required",
}

def summarize(fields):
    ports = fields["ports"] or "all ports"
    methods = fields["methods"] or "all methods"
    text = f"{LABELS[fields['action']]}: {fields['hosts']} on {ports}, {methods}"
    if fields.get("hosts_truncated"):
        text += " (host list cut)"
    if fields.get("ports_truncated"):
        text += " (port list cut)"
    return text
```

With a customer-managed encryption key, or when the organization couldn't be checked for one, fields such as `hosts` and `methods` are always empty, so the "all methods" label would be unreliable there.